Lucia is adding an assistant to her Spring project in Java and wants Claude to call tools from outside servers. She needs to know which libraries belong in her Maven build before she writes any code.

The Spring AI client example for the Model Context Protocol (MCP) requires two dependencies in `pom.xml`, both under the group `org.springframework.ai`:

```xml
<dependency>
    <groupId>org.springframework.ai</groupId>
    <artifactId>spring-ai-starter-mcp-client</artifactId>
</dependency>
<dependency>
    <groupId>org.springframework.ai</groupId>
    <artifactId>spring-ai-starter-model-anthropic</artifactId>
</dependency>
```

The starter `spring-ai-starter-mcp-client` creates MCP clients from her server configuration, and `spring-ai-starter-model-anthropic` is the Anthropic model starter. The example lists both as required. This Java client uses MCP protocol version 2025-11-25, so it will not connect to servers that accept only 2026-07-28.